**Walkthrough: what happens when you run `/claude-api cost-optimize`**

You have a repository that calls the Claude API and a bill you want to lower. The claude-api skill's `cost-optimize` command runs an ordered workflow over the whole picture: request shape, caching, loop structure, output, batching, effort and model.

```
/claude-api cost-optimize
```

**Step 0** establishes three things: the scope, the quality bar and the baseline. Expect questions here, since the workflow is interactive by design and works with you when context is missing or a step would spend real money. Fetching Anthropic's Pricing and Cost Optimization pages is a required part of this step. Those pages hold the per-model figures, which move with every model release, and they override any measured figure quoted inside the skill when the two disagree.

**Along the way**, the workflow runs a prompt audit as one sub-lever of input hygiene. That audit also exists as its own subcommand, `prompt-audit`, which looks only at prompts, skills and tool descriptions. Choose it when the prompt surface is all you want examined.

**Step 3** is the validation loop. Any savings expectation you see before this point comes from Anthropic's published runs and indicates the direction and rough size of an effect. It is not a guarantee. Validation on your own project is what makes a number true for that project.

**Step 4** hands over two deliverables: the cost profile and the changes.

One check is worth making before you start. If your real constraint is response time and spend is acceptable, the sibling workflow `latency-optimize` is the one that fits.